**Q: New to Claude Code Desktop on Windows. I started a new session and the prompt box is in the center of the window. Where do I tell it to use my WSL Ubuntu?**

With the prompt box in the middle of the Code tab window, use the controls underneath it. The second control is the **Runs on** menu. Open it, go into the **Other machines** submenu, and pick one of your installed WSL 2 distributions.

If the **Runs on** menu is hidden, open the folder menu instead, which is the first control under the box, and look under **Environments > Other machines**. These steps are specific to the centered prompt box; when the box is elsewhere, you use the environment selector and look under **WSL**.